`pip install anthropic` installs the Anthropic Python SDK, which connects Python applications to the Claude API. The package handles synchronous calls, asynchronous calls and streaming responses. It also integrates with five platforms: Amazon Bedrock, Claude Platform on AWS, Claude Models on Google Cloud (Anthropic managed), Claude Models on Google Cloud (Google managed), and Microsoft Foundry. The AWS and Google Cloud integrations are installed through optional pip extras, while Foundry support ships in the base package.

```bash
pip install anthropic
```